**Writing one path check for Windows and other platforms**

To make a Claude Code `PreToolUse` path check work with Windows backslash paths as well as forward-slash paths, do two things in order. First convert the separators; then look for a segment such as `/src/` within the path rather than a pattern anchored with `^`, since `Write`, `Edit`, and `Read` always report an absolute `file_path`. A hook written in Python does the conversion with `file_path.replace("\\", "/")`, and one saved as a Bash script file uses:

```bash
FILE_PATH="${FILE_PATH//\\//}"
```